**When a read-only dashboard gains action buttons**

A Claude Enterprise dashboard built on a Compliance Access Key can display plugins and connector requests, but adding "Delete plugin" or "Approve request" buttons needs another credential. Creating, changing or deleting plugins, or editing installation or marketplace settings, calls for `write:plugins`. Approving, denying, blocking or unblocking calls for the write scope for connector requests. Both scopes go on an Enterprise Admin API key. The Connectors API is still in beta, requires `anthropic-beta: ce-connectors-2026-09-16`, and excludes organizations with HIPAA readiness enabled.